In the next-steps plugin, two hooks control whether the suggested prompts are visible. The `ui.render` hook on `AbovePrompt` draws the suggestions as buttons, which is how they come to sit above the input box. The `turn.start` hook hides them. Both are among the hooks in the plugin's `hooks/register.tsx` file, alongside `turn.complete`, where the suggestions are requested.